**Getting "Computer use is in use by another Claude session" in Claude Code. Fix?**

Exit the other Claude Code session. The message means a different session holds the lock for computer use, the feature that lets Claude control apps on your Mac from the CLI. Only one session can hold that lock, and the holder keeps it until it exits, even when its task is already complete.

A crash is handled for you. If the other session died instead of exiting normally, the lock is released automatically once Claude detects that the process is no longer running.